**We named our launcher in the SSH host's managed settings. Does that force every Claude Desktop on 3P session on that host through it?**

No. The host's settings can't do this alone. Any device on which `claudeCodeProcessWrapperEnabled` is `false` or missing skips the corporate launcher that the host names, whether or not you manage that device.

What happens next depends on the inference credential in that device's configuration. If it is a kind that is refused on a remote host, Claude Desktop refuses the SSH session at the start. With any other kind, Claude Desktop starts the Claude Code engine on the host directly, using that credential or the user's AWS or Google sign-in on the host.